Your own phrasing, such as "skipped", isn't an acceptable reply for a browser call that never ran. When one of Claude's browser calls fails and later calls in that turn are passed over, each of them gets prescribed text, is marked with `is_error`, and repeats the call's `toolset_name`. The tool runner in the Anthropic Python and TypeScript SDKs sends that reply, and a loop you write for the beta browser toolset has to match it. The required text, stored here as a constant, is:

```python
NOT_EXECUTED = "Not executed: an earlier action in this turn failed."
```